Zoom told a startup founder that his app lacked permission for a call, so he switched the permission on in the app's settings and tried again. The refusal came back word for word, and he now suspects the setting didn't save.

He has done half of the fix. The Token + Scope Playbook, in the partner-built Zoom plugin in Anthropic's knowledge-work-plugins repository, says that a Zoom REST API error about missing scopes (the permissions an endpoint needs), such as `"does not contain scopes"`, requires both of these steps:

1. Enable the scopes in Marketplace for the app.
2. Obtain a new token.

The second step is needed because tokens won't gain scopes retroactively. The token he already holds was issued before the change, so he has to get a new one and repeat the call with it.